**The Anthropic Python SDK accessor is `spend_limits.increase_requests`, so the URL must be /v1/organizations/spend_limits/increase_requests, right?**

No, the HTTP path is not nested the way the accessor is. It uses a single segment, `spend_limit_increase_requests`, directly under /v1/organizations. Two methods read these requests:

```python
requests = client.organization.spend_limits.increase_requests.list()
one = client.organization.spend_limits.increase_requests.retrieve(
    spend_limit_increase_request_id
)
```

`list(**params)` sends GET /v1/organizations/spend_limit_increase_requests and returns `SyncPageCursor[SpendLimitIncreaseRequest]`, a cursor-paginated list. `retrieve(spend_limit_increase_request_id)` sends GET /v1/organizations/spend_limit_increase_requests/{spend_limit_increase_request_id} and returns one `SpendLimitIncreaseRequest`. In Python you keep the nested accessor, and in raw HTTP you use the flat path.